# How to rename a federation rule with the Claude API

A federation rule is the workload identity federation object that lets an external OIDC identity receive Anthropic OAuth tokens. These steps change its name and description through the beta Update Federation Rule endpoint.

**1. Get the right credential.** The endpoint accepts only an OAuth access token with the `org:admin` scope. Run `ant auth login --scope org:admin`, or obtain the token from a workload identity federation rule. An Admin API key will not work here.

**2. Choose the name.** `name` is a slug of lowercase letters, digits and hyphens, from 1 to 255 characters long. It must be unique within the organization, and a duplicate returns 409.

**3. Decide on the description.** A string of up to 2000 characters replaces the old text. Leaving `description` out keeps the current value, while `null` clears it, and the field is then stored as an empty string.

**4. Send the partial update.** `$OAUTH_TOKEN` holds the token from step 1.

```bash
curl https://api.anthropic.com/v1/organizations/federation_rules/$FEDERATION_RULE_ID \
    -H 'Content-Type: application/json' \
    -H 'anthropic-version: 2026-10-21' \
    -H "Authorization: Bearer $OAUTH_TOKEN" \
    -d '{"name": "prod-deploy-pipeline", "description": "Deploys production"}'
```

The request is a `POST`, and the last path segment is the `federation_rule_id` of the rule being changed.

**5. Check the issuer first if it is a shared one.** For rules on GitHub Actions, GitLab, Buildkite, Terraform Cloud or Google, the requirement that `match` constrain tenant identity is checked again on every update. If the stored `match` does not yet do so, a request containing only a new name or description is not enough. Add a conforming `match` to the same request body.